Priya runs build infrastructure at a logistics company. The script that brings up machines for her team's cloud coding sessions also launches a small helper and leaves it running, and the helper's chatter keeps landing in a log where she doesn't want it.

Her script is the `spawn-runner` hook of a Claude Code self-hosted environment (public beta on Team and Enterprise plans). The orchestrator runs this hook to start runners, the processes that execute sessions, on demand. A process that the hook leaves in the background writes to the hook's stdout and stderr unless it is redirected. Priya should send its output to a file that the hook's user can create, with the redirect ahead of any `&`:

```bash
your-background-command >> "$HOME/claude-runner.log" 2>&1 &
```

She replaces `your-background-command` with the command that starts her helper.